Getting earlier chats, projects and skills back after being removed from a Claude Team or Enterprise organization depends on how the person returns. They need to rejoin the same organization under the email address they used before. When an organization re-adds the member in that way, the previous chats, projects and skills are restored.